**Maintaining one stored secret: look up, update, delete**

Routine upkeep of a secret in Claude Managed Agents (beta) involves three actions on a credential, the individual secret kept in an Anthropic-managed vault. Looking it up yields its metadata and uses `GET`; the operation is GetCredential. Updating it uses `POST` and is named UpdateCredential. Deleting it uses `DELETE`, which is DeleteCredential. Each request carries the vault's ID followed by the credential's ID, in the path `/v1/vaults/{vault_id}/credentials/{credential_id}`.

```
POST /v1/vaults/{vault_id}/credentials/{credential_id}
```